**We're on Legacy ZDR, so nothing can land in Anthropic's storage while the new bucket setting kicks in. Correct?**

Incorrect. With Enterprise Frontier Safeguards (beta) on Claude Platform on AWS, Sealed Safety Data (prompts, responses, and model reasoning encrypted in Anthropic's format) might go to Anthropic-managed storage until your bucket selection takes effect. A Legacy Zero Data Retention (ZDR) arrangement doesn't prevent that, and neither does using a new workspace.

Send only test requests containing no sensitive data, and watch your bucket for a new object under `slab/` or `safeguards-data/slab/`. Once the first one arrives, wait 10 more minutes before sending real traffic. If another workspace already sends data to the same bucket, new objects don't prove your change took effect, so ask your Anthropic account team first.